**Q: Express admin setup endpoint for a Claude connector: method, body, expected response? And can it redirect?**

It's a `PUT`, and it can't rely on a redirect. In express admin setup for Enterprise Managed Auth (Claude Team and Enterprise plans), Claude sends the issuer one time to the `ema_setup_endpoint` URL from your token response and doesn't follow redirects. The setup access token goes in the `Authorization` header:

```http
PUT /ema/trusted-issuer HTTP/1.1
Host: auth.example.com
Authorization: Bearer setup-access-token
Content-Type: application/json

{"ema_issuer": "https://identity.anthropic.com/issuers/<issuer-id>"}

HTTP/1.1 200 OK
Content-Type: application/json

{"aud_tenant": "your-tenant-id"}
```

On success, store `ema_issuer` as the only trusted issuer of the token's workspace (the customer's tenant in your product), turn on Enterprise Managed Auth, and answer `200 OK`. Return your tenant ID as `aud_tenant` if your product uses one.